**I run an engineering team and I'm curious what was actually slowing Satispay down before it adopted Claude Code. What did things look like?**

Senior review was the bottleneck. When Fabio Rapposelli joined Satispay as Chief Technology Officer in 2025, the team was weighted toward earlier-career engineers, and the codebase included legacy services that were hard to maintain. Anthropic's case study describes the default workflow this way: an engineer picked up a ticket, spent significant time orienting in a service they had never touched, drafted a change, and waited for a senior engineer to review it. That review did three jobs at once, namely teaching, quality gate and context transfer. Roadmap velocity suffered, and senior engineers' time went to enabling others rather than building.